An operations coordinator at a wholesale supplier inspects a calendar event and finds that its parts disagree. The timestamp reads 11:00 with an Eastern offset, while the label beside it says Pacific. She has to decide which to believe.

The chain-seams guide in Anthropic's Small Business plugin gives a firm order of trust: "Trust the offset in the timestamp, never the wall-clock digits." The offset is unambiguous. A `timeZone` label sitting beside a contradicting offset is treated as an artifact and loses.

In the guide's example, events carry an offset of `-04:00` while their `timeZone` field says `America/Los_Angeles`. Reading by the offset, an 11:00 event is 08:00 in Portland, where that business is located. Printing the digits as they stand would be three hours wrong. The guide also has Claude tell the owner about the disagreement instead of resolving it silently.